The `/claude-api` command lets Claude help move code to Claude Opus 5.6, whose model ID is `claude-opus-5-6`. Given this instruction, it migrates an existing project:

```text
/claude-api migrate this project to claude-opus-5-6
```

A second instruction asks Claude to check what would break and to leave the code unedited:

```text
/claude-api list what breaks moving to claude-opus-5-6. Don't edit code.
```